Hiroshi handles operations for a board game publisher and is removing a Claude Console organization named Tabletop Lab. He clicked the red button on the Organization page, a box popped up over the screen, and he is unsure whether the organization is already gone.

It is not gone yet. After a Console Admin clicks "Delete organization" at platform.claude.com/settings/organization, a modal (a dialog on top of the page) appears with the title "Delete [your org name]". For Hiroshi it reads "Delete Tabletop Lab". To move forward, he clicks "Acknowledge & continue."

A further step remains after that: typing "delete [your org name]" as the modal indicates and clicking "Delete this organization." The name in the modal's title lets Hiroshi check that he has the right organization, which matters because deletion affects all members and cannot be reversed after seven days.